**Q: New here. Is a claude.ai account the only credential Claude Code accepts?**

A claude.ai login is one of several options. Claude Code supports these authentication types:

- claude.ai credentials
- Claude API credentials
- Microsoft Foundry Auth
- Bedrock Auth
- Vertex Auth
- Anthropic profile and Workload Identity Federation credentials
- Claude apps gateway session tokens

That range covers individuals signing in with their own account, teams working through a cloud provider such as Amazon Bedrock or Microsoft Foundry, and organizations that run a self-hosted Claude apps gateway. Which one you use depends on how you or your organization set up access to Claude.